**How to Check a Routing Decision from the Zoom Plugin's `zoom-general` Skill**

The routing reference in the `zoom-general` skill, part of the partner-built Zoom plugin in anthropics/knowledge-work-plugins, describes a router that sends developer queries to specialized Zoom skills. These steps verify an output against that reference.

1. **Confirm the shape.** The output is a JSON handoff contract and should contain six fields: `primarySkill`, `chainedSkills`, `confidence`, `rationale`, `needsClarification` and `warnings`.

2. **Read the rationale.** This field is an array of strings. One entry has the form `primary=<skill>`, one has the form `signals=<JSON of detected signals>`, and one has the form `chained=<comma-separated skills>`. Signals are the intent flags found by keyword matching. The example router builds the array like this, writing `none` when nothing is chained:

```ts
const rationale = [
  `primary=${primarySkill}`,
  `signals=${JSON.stringify(signals)}`,
  `chained=${chainedSkills.join(',') || 'none'}`,
];
```

3. **Try a vague prompt.** When the prompt is unknown or carries few signals, the expected result is `primarySkill` set to `zoom-general` and one clarifying question, which the example router places in `needsClarification`.

4. **Run the same prompt again.** The reference expects deterministic routing, so an identical normalized prompt should come back with an identical decision. Comparing the two `rationale` arrays shows whether the detected signals, the primary skill and the chain matched across runs.